**Nightly database dumps aren't enough**

An operator who dumps the database every night might assume that agent files are covered. On self-hosted Claude Managed Agents they are not, since the database backup doesn't contain what is inside the files. Nor does the server encrypt that data. Both tasks, backup and encryption, have to be arranged by the operator for the place where the Files API (preview) actually puts file contents: the file store.